The MIME type `text/plain` is the route for using plain text files in Claude's `document` content blocks. A .txt, .csv, or .md file is uploaded to the Files API with that MIME type and then referenced by its `file_id`, with no conversion step. In Python, the upload looks like this:

```python
client = anthropic.Anthropic()

with open("/path/to/notes.md", "rb") as f:
    file_upload = client.files.upload(file=("notes.md", f, "text/plain"))
```

Binary formats such as .xlsx or .docx are not supported in document blocks. They have to be converted to text or PDF first.